**We already run AI impact assessments with the ai-governance-legal plugin. Do those connect to the gap analysis at all, or are they separate exercises?**

They connect. In Anthropic's claude-for-legal repository, the ai-governance-legal plugin has a skill called aia-generation for AI impact assessments (AIAs) and another called reg-gap-analysis, which compares a new AI regulation or guidance with your current governance posture. An AIA flags regulatory obligations for a specific system. Those flagged obligations feed into reg-gap-analysis under two conditions: when the regulation is new, or when coverage is uncertain. An obligation noticed while assessing one system therefore becomes an input to the gap list and remediation plan that reg-gap-analysis produces.